**Q: I keep four plugins in one GitHub repo, each in its own folder. Can I submit the whole repo to Anthropic's directory in one go?**

No. The developer portal at claude.ai/directory/manage treats each plugin folder as its own submission, so a repository holding four plugins needs four submissions. For each one, select **Submit new**, choose **Plugin bundle**, and enter the same repository on the **Source** step. What differs is the **Plugin path** field, where you name the folder that holds that plugin's `.claude-plugin/plugin.json`. The plugins can stay together in the one repository; only the submissions are separate.